A developer at a furniture retailer has built a support agent on the Messages API with two tools, one that looks up orders and one that starts returns. Claude sometimes starts a return when the customer only asked where a package is, and each tweak to the system feels like guesswork.

Getting tool calls right takes three steps. First, rewrite each tool's description so that it says when Claude should call the tool and also when it should not. The returns tool, for example, would state that it is not for delivery questions. Second, test the tool calls with an eval, a repeatable set of test cases, so that the developer can check whether a change helped. Third, turn on strict tool use. Together, these are the fixes that suit an agent whose problem is wrong or faulty tool calls.